**What information comes back when Claude cites a RAG passage?**

Three questions get answered by each citation of a `search_result` block in the Claude Messages API. Which document was it? `source` and `title` identify it, and `search_result_index` gives its position in the request. Which part of it? `start_block_index` and `end_block_index` mark a range of text blocks. What did that part say? `cited_text` contains the wording. A RAG (Retrieval-Augmented Generation) application can count on these six fields, plus a `type` whose value for this kind of citation is always `"search_result_location"`.